The checkbox **Allow admins to access this settings page from any IP address** (Claude Console), or **Allow owners to access this settings page from any IP address** (claude.ai), lets an admin, or an owner in claude.ai, fix the IP allowlist (beta) from anywhere. Anthropic recommends selecting it. The cost is that an attacker who compromises an admin's or owner's session could update the allowlist from a remote location. Organizations that have set up the Compliance API can audit allowlist changes in its Activity Feed.